**Avoiding a hard-coded table of backup models**

Rather than storing which models may replace which after a refusal, an application can ask at run time. This works on Claude Platform on AWS, on Claude Models on Google Cloud (Anthropic managed) and on the Claude API. The request needs a `server-side-fallback` beta; if it carries only a `fallback-credit` beta, the data is omitted. The answer comes from the Models API at `beta/models`, in `beta_model_info.allowed_fallback_models`.